The audit-xls skill, part of the earnings-reviewer agent plugin in Anthropic's GitHub repository anthropics/financial-services, tells Claude to deliver the results of a spreadsheet audit as a findings table. The table has seven columns: #, Sheet, Cell/Range, Severity, Category, Issue and Suggested Fix. Its header appears in the skill in this form:

```
| # | Sheet | Cell/Range | Severity | Category | Issue | Suggested Fix |
|---|---|---|---|---|---|---|
```